`devexpress-winforms-data-grid` is a skill in Dx Winforms, the Claude marketplace plugin made by DevExpress. It covers the DevExpress WinForms Data Grid, meaning `GridControl` together with its views: `GridView`, `BandedGridView`, `AdvBandedGridView`, `CardView`, `LayoutView`, `TileView` and `WinExplorerView`. The same skill also covers the `TreeList`, the control for hierarchical data.